`mcpPersistentAlwaysAllowEnabled` is a configuration key for Claude Desktop on third-party (3P). When an admin sets it to `false`, users lose **Allow for this task**, the approval choice that stops Claude from asking again in a task before it creates, saves, or uploads files to designs and decks. The same value affects Code, where Claude Desktop then offers **Allow for this session** in place of **Always allow**.

```json
{
  "mcpPersistentAlwaysAllowEnabled": false
}
```